**Code review: an options object ported to the Claude Agent SDK (Python)**

A teammate moved an expense-approval agent over from the OpenAI Agents SDK and submitted this configuration. `policy_server` is an in-process MCP server named `expense`, built with `create_sdk_mcp_server` around a custom `check_policy` tool.

```python
expense_options = ClaudeAgentOptions(
    model="claude-sonnet-5-5",
    system_prompt=expense_system_prompt,
    mcp_servers={"expense": policy_server},
    allowed_tools=["mcp__expense__check_policy"],
)
```

*Comment 1: two fields are left unset.* Since `claude-agent-sdk` 0.2, omitting `setting_sources` and `permission_mode` has consequences. The agent loads your user and project Claude Code settings, and the CLI chooses the permission mode. Set both explicitly to avoid that.

*Comment 2: the agent also needs to look at files.* No custom tool is required for that. The SDK ships built-in tools, among them Read, Edit, Bash and Grep, and they go into `allowed_tools` by plain name next to the `mcp__{server_name}__{tool_name}` entries. Tools that write files or run shell commands will prompt for approval unless `permission_mode` is `"acceptEdits"` or `"bypassPermissions"`.

The revised version:

```python
from claude_agent_sdk import ClaudeAgentOptions

expense_options = ClaudeAgentOptions(
    model="claude-sonnet-5-5",
    system_prompt=expense_system_prompt,
    mcp_servers={"expense": policy_server},
    allowed_tools=["Read", "Grep", "mcp__expense__check_policy"],
    setting_sources=[],
    permission_mode="default",
)
```

*Comment 3: the calling code uses the stateless `query()` function.* That function suits one-off calls that use built-in tools. This agent brings a custom tool through `create_sdk_mcp_server`, so it should run under `ClaudeSDKClient`, whose persistent transport handles the handshake with the in-process MCP server.